**Why do I keep getting bland, could-apply-to-anyone answers about my research? And do I really have to re-explain my project every time?**

According to the Claude Academy course AI Fluency for Scientists (beta), AIs tend to give generic answers unless they have context about your work. The part titled "Give AI the context and goals it needs" covers what an AI has to know to be helpful and how to make that context persist between sessions, so repeating yourself isn't necessary. By the end of it, you have an AI that already knows your research, your methods and your goals, along with five experiments to try with it.